In a language-learning Discord channel, a conversation about verb tenses has drifted into travel plans. Tomás, the tutor who runs it, wants to steer people back with a short message that fits what was said and does not notify members who have no reason to be alerted.

Discord Messages Skills by Automations.app, a Claude marketplace plugin developed independently of Discord, includes `discord-channel-thread-replies` for this. The skill drafts concise, in-context Discord replies, thread starters, Q&A prompts and topic redirects. Two conditions shape its drafts: it preserves context, and it avoids unwanted pings, meaning notifications that people did not want. Tomás needs a topic redirect, and he could also use a thread starter to give the travel talk its own place. The skill only drafts, because the plugin has no account connection and does not send messages.